**Matching Claude's /api/lti/ addresses to Canvas fields**

Two addresses under `claude.ai/api/lti` appear in the Canvas setup for Claude for Education. The one ending in `login`, `https://claude.ai/api/lti/login`, goes into the OpenID Connect Initiation Url field. The one ending in `keys`, `https://claude.ai/api/lti/keys`, is entered for the JWK method. An administrator supplies both while creating the Claude LTI Developer Key in Canvas, under Admin -> Developer Keys.